An endpoint engineer manages Windows computers on an agency network that blocks `downloads.claude.ai`. Staff will soon want their old chats and projects moved from the browser version of Claude into the desktop app, and he wants to know whether the block gets in the way.

It does. The import from Claude for Government Web (the web app) into Claude Desktop needs Claude Desktop to download a component. On a network that blocks `downloads.claude.ai`, the administrator should deploy the offline installer, which is described under Installer and packaging in the Windows fleet checklist for Claude for Government.

He should also see that members are on Claude Desktop 4.29.0 or later, the minimum for the import. Members then start it themselves from **Settings**, **Import & export**, **Import…**.